# Briefing: credentials and trust boundaries in the Archil EDGAR demo

**What runs.** The Archil EDGAR demo lives in anthropics/claude-quickstarts under `managed-agents/self-hosted-sandboxes/archil/`. Analyst agents, one per company or person, work inside Archil persistent sandboxes that share a disk holding the SEC EDGAR insider-filing history. They chart insiders, roles, trades over time and the other companies where those people file, then write their reports to the same disk.

**What the operator supplies.** The host needs Python 3.10+ with the Archil SDK (`pip install -r requirements.txt`), `jq`, and `ant` CLI 2.0 or later (`brew install anthropics/tap/ant`) after `ant auth login`. The Archil console provides the disk's `dsk-...` ID, an API key from the API keys page, and a Disk Token from the page of the disk.

**What happens per session.** The control plane is a normal self-hosted environment. The host runs `ant beta:worker poll`; for each claimed session, `on-work.py` creates a sandbox, runs `archil mount --shared` at `/mnt/edgar` and `archil checkout reports/<session>`, keeps `ant beta:worker run` going until the session idles, and finally checks in, unmounts and deletes.

**Where each credential goes.**

- The environment key claims work, and it enters every sandbox for `ant beta:worker run`.
- The Archil mount token enters every sandbox for `archil mount`.
- The Archil API key remains on the host.

**The consequence.** An agent runs bash inside its sandbox and can read the two tokens placed there. In the README's words, "the sandboxes protect the host, not sessions from each other." Its instruction is to scope the token to a disk that holds nothing else.